The hillclimb in Claude API cost optimization is a loop of single changes measured against the project's eval, the check that scores the output of its Claude calls. It becomes available once the project has such an eval. One cost lever is changed, the eval is run, and the change is either kept or reverted before the next lever is tried. In the claude-api skill's `cost-optimize` workflow, this procedure belongs to Step 3.